**Typing into a field, with or without submitting**

Devon's Claude Code mod keeps a scratch list of notes in a pane. He needs to check two behaviours: a note is added on Enter, and a half-typed note is not. Until now he typed both cases by hand.

In a TypeScript test run with `claude plugin test`, `$.ui.mount` draws the pane and returns a handle whose `input` method does the typing. It puts the text into the `Input` with the given key and then presses Enter. Adding `kind: 'change'` types the text without submitting it. If the field has `rows`, the text can contain `\n`.

```typescript
// ui is the handle returned by await $.ui.mount(...)
await ui.input({ key: 'new-note', text: 'buy milk' })
await ui.input({ key: 'new-note', text: 'buy br', kind: 'change' })
// only for an Input that has rows
await ui.input({ key: 'new-note', text: 'eggs\nflour' })
```

The first call submits, and the second leaves the text unsubmitted.